The campaign-plan skill in Anthropic's Marketing plugin tells Claude to recommend channels based on a campaign's audience and goal, and to give up to four details for each one. Claude is to explain why the channel fits the audience and objective, recommend content formats, and estimate the effort level as low, medium, or high. The fourth detail, a suggested budget allocation, applies only if the user provided a budget.